**`IMeetingServiceEvent` and other Zoom Linux SDK event listener interfaces**

`IMeetingServiceEvent`, `IMeetingParticipantsCtrlEvent` and similar event listener interfaces in the Zoom Meeting SDK for Linux declare many pure virtual methods. A C++ class that implements one must implement all of them, even if the bodies are empty. Otherwise the build fails with "invalid new-expression of abstract class type". The Zoom plugin's Linux guide says to check the SDK headers for the complete list, and notes that specific methods and types may vary by SDK version.